An auction house wants catalogue entries in its house style: terse, dated, dimensions last. The developer has tried describing that style to Claude Sonnet 5.6 with adjectives such as "restrained" and "scholarly", and the entries still come back in varying shapes from lot to lot.

Showing finished entries is the technique to reach for. Including well-crafted examples in the prompt is called few-shot or multishot prompting, and it is one of the most reliable ways to steer the format, tone and structure of Claude's output. On current models (Claude 4.6 and later, and Claude Haiku 4.5), it improves accuracy and consistency, and 3–5 examples give the best results.

```xml
<examples>
  <example>Oak writing desk, c. 1890. Brass handles. 110 x 60 cm.</example>
  <example>Pair of silver candlesticks, undated. One repaired. 24 cm.</example>
  <example>Watercolour, harbour scene, 1952. Signed. 30 x 41 cm.</example>
</examples>
```